**Q: Our ticketing provider hosts its own tools, and I'd like Claude to work with them from the app we're building on the Claude API. Is there a supported route for reaching something another company hosts?**

Yes, provided that company has deployed a remote MCP server. MCP is the Model Context Protocol, and a remote MCP server offers remote access to services and tools through it. Developers connect Claude to these servers with the Anthropic MCP connector API, so check whether your ticketing provider is among the companies that run one.

If it is, treat the server as a third-party service. Read the provider's terms, look over its security practices, and connect only if you trust the server after that review.